**The `@tool` decorator (Claude Agent SDK for Python)**

`@tool` defines a custom tool, a Python function that Claude can invoke as needed. Its three arguments are the tool's name, a description and an input schema. In the example, the decorated async function reads its input from `args` and returns a dict whose `content` list holds a text item.

```python
from claude_agent_sdk import tool

@tool("greet", "Greet a user", {"name": str})
async def greet_user(args):
    return {
        "content": [
            {"type": "text", "text": f"Hello, {args['name']}!"}
        ]
    }
```